**Questions and answers on "Building Effective AI Agents: Architecture Patterns and Implementation Frameworks"**

*Which range of agent designs does the guide discuss?*
Its architecture patterns start with single agents and extend to multi-agent orchestration, the coordination of multiple agents. Alongside the patterns, it presents use cases from the real world.

*Does it help a team pick one design over another?*
Yes. One of the three things the guide covers is a decision framework, which a reader uses to find the pattern that fits a given use case.

*Who published it, and whose experience does it reflect?*
Anthropic published it on claude.com. The guide draws on strategies from Anthropic's customers as well as from the company's internal teams, and Anthropic describes those strategies as "proven".

*What goal is it written for?*
The guide is directed at enterprise AI transformation. Its case for agents is addressed to companies across industries and is not limited to one sector.

*Why would a company that already uses automation look at agents?*
Anthropic's answer in the guide is that agents hold the potential for scaling operations "in ways current automation could never deliver". It points to complex multistep processes whose path forward is not fixed in advance, to problem-solving that is open-ended, and to dynamic decision-making. This is Anthropic's claim about what agents make possible.

*How long is it?*
The claude.com page marks the guide as a 63-minute read.